**Two parked sessions compared: `bash` and `show_chart`**

In the assistant-ui × Claude Managed Agents quickstart (anthropics/claude-quickstarts), the session can stop, or park, on a tool call and wait for the app. The `bash` tool and the `show_chart` tool both cause this, but they need different replies.

| | `bash` | `show_chart` |
|---|---|---|
| Kind | Built-in, set to `always_ask` | The quickstart's one custom tool |
| Who executes it | The session's sandbox, once allowed | The client; Managed Agents does not run it |
| Card | Terminal with `$ command`, the approval gate, then stdout (error output in red) | Inline SVG chart drawn from the tool's input |
| Reply that resumes the session | `user.tool_confirmation` | `user.custom_tool_result` |

For the chart, the session controller sends the result "Rendered to the user in the chat." and the agent carries on. The two reply types are not interchangeable: a custom tool takes a result, never a confirmation, and sending `user.tool_confirmation` for one produces a 400.

Both cards belong to a render-only assistant-ui toolkit in `components/tool-uis/`, registered with no client `execute` and no build plugin. The rest of that toolkit covers the analyst's other tools. `web_search` shows its query as a chip and its `search_result` blocks as source cards, while `web_fetch` shows the URL followed by a preview of the response. `read`, `write`, `glob` and `grep` display a path or pattern with collapsible output. `edit` presents `old_string` → `new_string` as a unified diff in assistant-ui's `DiffViewer`. MCP tools and any other custom tools fall through to `ToolFallback`.